**Q: openshell-policy quickstart, production phase: what keeps checking the agent?**

Three things keep working in the Run phase of the `openshell-policy` reference in anthropics/claude-quickstarts, which holds Claude Managed Agents sessions in NVIDIA OpenShell sandboxes to a signed ceiling on network access.

First, CI runs `agentpolicy check` on every change to `policy/`, with OpenShell's real prover on `PATH`. The repository's `.github/workflows` installs that prover pinned by checksum. Second, the dispatcher service proves each sandbox before its worker starts, so a sandbox gets a worker only once its policy is shown to allow nothing the ceiling does not. Third, the audit collector service stays on, because its records are your evidence of what the agent did reach.